Yusuf administers his company's Claude Platform account and is scripting a quarterly review of credentials in TypeScript. His plan has four steps: take an inventory, change some entries, issue new ones and remove old ones.

The Anthropic TypeScript SDK handles the first two through `client.organization.apiKeys`. `list` sends GET /v1/organizations/api_keys and returns an `APIKeysPage`. `retrieve` takes only the key's ID and sends GET /v1/organizations/api_keys/{api_key_id}. `update` sends POST to that same path with the ID and a parameters object. Both return an `APIKey`.

```ts
client.organization.apiKeys.list({ ...params })             // -> APIKeysPage
client.organization.apiKeys.retrieve(apiKeyID)              // -> APIKey
client.organization.apiKeys.update(apiKeyID, { ...params }) // -> APIKey
```

No `create` or `delete` method is listed for `client.organization.apiKeys`, so Yusuf shouldn't build his last two steps on such calls.